On macOS and Linux, Claude Desktop has to be able to locate the program that an SSH `ProxyCommand` runs. Exporting a `PATH` that contains the program's folder takes care of this, and so does replacing the bare program name in the `ProxyCommand` with its full path. Use either change when Desktop displays `Install <host>’s proxy program, or fix its path` or `Proxy program not found`.